"Mapping Your Teaching Context", an exercise in Lesson 1 of Claude Academy's course on teaching AI Fluency, has two preparation steps. First, the educator shares the fluency summary attached to the lesson with the AI assistant so that it understands which Framework is meant, namely the AI Fluency Framework. Second, the educator shares the video transcripts from the Lesson 1 resources so that the AI understands the four teaching approaches.